`lapsed` activities, which mark a Security posture attestation that ended automatically, have limited coverage in the Activity Feed of Anthropic's Compliance API. An attestation of a manual security control never gets one. Among the changes that could end an attestation, not all produce a `lapsed` activity. Separately, the arrival of an attestation's end date does not always produce an activity, so an integration should not wait for one.